Creatinine clearance (CrCl) under 30 mL/min calls for holding or discontinuing a study drug, and a value of 30-50 mL/min calls for a one-level dose reduction. Creatinine itself is compared with baseline: above 6× or dialysis (Grade 4) ends treatment permanently, >3-6× (Grade 3) pauses it until creatinine falls to ≤1.5× baseline or CrCl reaches ≥50 mL/min and then lowers the dose one level, and 1.5-3× (Grade 2) allows treatment to continue under weekly monitoring. These are template entries, not medical advice, from the renal toxicity table in the clinical-trial-protocol skill of Anthropic's anthropics/healthcare repository.